Visitors chat with a museum guide app as they walk through the galleries. A backup model has just answered a question about one exhibit, and the visitor is already typing the next. The developer does not want to lose that answer from the history.

It can stay. The app runs message threads (beta header `message-threads-2026-08-12`) with server-side fallback on the Claude API, and a fallback-written turn isn't stored in the thread. Build a new request with `"thread": {"type": "create"}` that holds the entire conversation, the fallback model's response, and the visitor's new message. Leave the `server-side-fallback-2026-07-01` beta header in place.

Inspect the result like any other response. Handle a `stop_reason` of `"refusal"` or `"schema_enforcement_failed"` first, then look in `usage.iterations` for `fallback_message`. Once a response has no such entry, its `id` becomes the `previous_message_id` of the next continue request.